**Self-test: four claims about Claude Tag Bundles**

Decide whether each claim about the Claude Tag API is true, then read the answer. The API is in beta (`experimental-claude-tag-2026-10-21`) and serves Claude Enterprise organizations only. A Bundle target is the record of a Bundle's attachment to one Slack channel or workspace.

**1. "Reading a Bundle object shows what the Bundle grants access to."**
False. `beta_claude_tag_bundle`, on `beta/organization/claude_tag/bundles`, contains the name, the description, and the instructions. The granted access isn't in it.

**2. "In the Python SDK, retrieving a target takes two IDs."**
True. The target ID is the positional argument, and the Bundle ID goes in `bundle_id`:

```python
client = anthropic.Anthropic()

target = client.beta.organization.claude_tag.bundles.targets.retrieve(
    "btgt_011CZkZpBv9yQd6wKhAr8MnU1CZkZwPd5fSj8tMxUr3ZcH",
    bundle_id="capp_011CZkZjLP1cWxj5EtMmdgbq",
)
```

**3. "Detaching a Bundle resets the channel's settings, and it works on any channel."**
Both halves are false. A detach request leaves the settings of the channel or workspace untouched, and so does an attach request. Either one returns `400` if an on-call setup manages that channel or workspace, or if the Bundle is the on-call Bundle.

**4. "After Update Bundle changes the instructions, sessions already underway continue with the earlier text."**
True. Running sessions hold on to the instructions that were in place when they started. If you correct a mistake in a Bundle's instructions, a session that was already running still has the uncorrected version.